A Claude Enterprise organization that wants fresher or older data than the beta Usage and Cost Analytics API gives won't get it from the older Enterprise reports. Their data arrives with the same 4-to-24-hour delay, reaches back no more than 456 days, and begins at 2026-01-01. The legacy reports in question live under `/v1/organizations/analytics/` and are named `user_cost_report`, `user_usage_report`, `cost_report` and `usage_report`.